**Q: I terminated my desktop's session in Claude's settings, so I take it everything on that machine now needs a fresh login, Claude Code included?**

Not Claude Code. Once you terminate a session from Claude's Active sessions list (under Settings > Account), that device has to log in again to access your Claude account, but Claude Code is the exception. Terminating the session logs the device out of your Claude account and leaves Claude Code logged in.

In your case, the desktop needs a new login to reach your Claude account through the session you ended. Don't count on that action to have signed out Claude Code on the same machine.